Ingrid is building an internal dashboard for a Claude Enterprise manufacturer, listing each bundle of skills the company uploads. Her first draft copies titles and dates from her own input files, and she wonders what the server reports back after an upload.

Create Plugin (`POST /v1/organizations/plugins`) in the Claude Plugins API returns a Plugin object with `type: "plugin"`. It includes `id`, `name`, `marketplace_id`, `latest_version_id` (the newest version) and `created_at` as an RFC 3339 timestamp. Four fields describe the served version, the one claude.ai serves to members: `components`, `content_scan`, `description` and `display_name`. All four can be null, so her dashboard needs null checks; `components` is null when not enumerated, and `content_scan` is null when the version has not been scanned. The Plugins API is available to Claude Enterprise organizations only, not to Claude Console organizations or those with HIPAA readiness enabled.